The operations director of a restaurant chain asks for a list of approved Claude plugins showing how each was rolled out and to which teams. Her systems analyst has been assembling it from old email threads.

Both details are in the Compliance API activity feed, `GET /v1/compliance/activities`, on the `org_library_submission_resolved` activity that records a decision on a submission to the organization library. The field `installation_preference` is the preference that the submission was accepted with: "available", "auto_install" or "required". It is unset on a denial, and also when an update to an existing library entry was accepted without one. The array `installation_preference_group_ids` lists the groups chosen to receive the entry at that preference, and it is empty on a denial or when no groups were chosen. When `audience` is "groups", those groups are the only members who can see the entry.